**What on earth is "saffron" in our activity feed?**

I pulled events from Claude's Compliance API and one `claude_user_settings_updated` activity has an `EnabledSaffron` update with a null value. No idea what that setting is.

It's memory. An `EnabledSaffron` update means the user's own memory setting changed in the organization that the event names, and the change is recorded when the setting is saved for one organization.

Null is not the same as off. When a value is missing or null, the user's stored settings don't decide the matter, so the default applies. A stored value also doesn't tell you whether memory was actually active, because the organization's settings can keep memory off whatever the user chose.